A freelance web developer wants to judge whether an AI-built application would be familiar enough for her to read, so she asks what stack it ends up on.

The agent in anthropics/riv2025-long-horizon-coding-agent-demo, the archived AWS re:Invent 2025 demo, builds a project called Canopy. Canopy is a serverless monorepo app, and its stack is separate from that of the harness that runs the agent. On the frontend she would find React 18/19, Vite 6/7, Tailwind CSS v4 and React Router v7. The backend runs on AWS Lambda with Node.js 20, behind an API Gateway HTTP API. Data is stored in Amazon DynamoDB using a single-table design. These versions come from the repository's ONBOARDING.md, which lists two major versions each for React and Vite.